**Troubleshooting: the latency numbers in a Claude eval report don't match the wait you care about**

*Setting.* You are hill-climbing a Claude-powered app for latency, rerunning a fixed eval after each change. Per-task rows go to `results.jsonl`, each with a `latency_s` field, and a report summarizes them.

*Symptom: the report shows a gain, but slow requests remain slow.* The latency column in the hill-climb report is a mean. Compare configurations at the percentile chosen for the project, and compute that percentile yourself from `results.jsonl`.

*Symptom: `latency_s` describes the wrong wait.* Each row must hold the task's value on the wait metric that the project settled on. For time to finish, store the seconds taken by the whole task. For a first-token metric, store the value from the task's first call.

*Symptom: the recorded tail looks shorter than the real one.* The runner scaffold omits retry waits and failed attempts from `latency_s`. If retries may be contributing to the slow tail, log them separately.

*Symptom: the winner changes from run to run.* The delta has probably not cleared the noise rules:

- Interleave the configurations being compared.
- Run three full passes for the configuration you keep, and three for the baseline it is compared with.
- Hold the measuring client and path fixed.
- Write "can't tell" when the data does not separate the two.

Check the runner's concurrency setting as well. Timed runs need a fixed value, and a maxed-out concurrency is the wrong setting for them.